Certified queries (beta) in Claude Data, the official queries a data team has approved, can come from two places. The team can certify queries directly in Claude, or it can use the definitions it already has in dbt, Looker, or Cube through existing MCP connectors. Anyone with write access to a Data artifact can certify. The feature is on by default on Team plans and off by default on Enterprise plans.